**I'm fairly new to Claude Code and I'm on Linux. My understanding is that if I want it to run browser tests with Chromium, I have to switch the sandbox off completely. Have I got that right?**

No, you can leave the sandbox on. Tools like Chromium need to create user namespaces in order to run, and Claude Code has a setting that lets sandboxed commands on Linux create them. Setting `sandbox.allowNestedUserNamespaces` to `true` in `settings.json` means developers who test in a browser can keep the sandbox enabled.

Keeping it enabled this way does not mean its limits can be trusted, though. According to Anthropic, code from a sandboxed command can end up running outside the sandbox while this setting is on, so none of the sandbox's restrictions should be relied on.